Claude Code cloud sessions are returned by neither the local nor the remote session endpoints of Anthropic's Compliance API, unless they belong to a project in the new projects experience, where coverage is in beta. The rule extends to Claude Code cloud scheduled tasks. Each run of such a task is a Claude Code cloud session, so the session endpoints usually don't return it. They can return a run that belongs to a project in the new projects experience, and the `project_ids[]` filter is the relevant parameter.